**The default profile type doesn't fit API resellers**

Saying nothing about type when creating a customer's user profile on Claude Platform gives you an `application` profile. An organization that resells API access needs the other of the two types for the customers it links through Linked billing, which is in beta. It selects that type at creation time, with the `access_type` field set to `passthrough`:

```json
"access_type": "passthrough"
```